**A planning conversation: can our agent look at screenshots?**

Two engineers are scoping a support tool built on Claude Managed Agents, in which users will attach screenshots to an agent session. They are discussing vision, Claude's ability to interpret images.

**Priya:** Before I estimate this, what do we have to switch on so the agent can see pictures?

**Tomás:** Nothing. Vision is marked "Always on" for Managed Agents, and it has the same marking for the Messages API. There is no enabling step to schedule.

**Priya:** Then the model choice must be the catch. Which ones read images?

**Tomás:** All of them. Each platform's vision table says all models. What changes from one platform to the next is which APIs are listed, which kinds of image source are accepted, and how large things may be.

**Priya:** So where is vision listed for Managed Agents?

**Tomás:** In four places: the Claude API, Claude Platform on AWS, Claude Models on Google Cloud (Anthropic managed), and Amazon Bedrock. Bedrock comes with a condition. An agent there takes base64 sources only, meaning the image data is encoded and embedded directly.

**Priya:** One customer asked about Microsoft Foundry.

**Tomás:** Foundry's vision table has a Messages API row and no Managed Agents row. Amazon Bedrock (bedrock-runtime) and Claude Models on Google Cloud (Google managed) look the same in that respect. For those three I would plan the screenshot feature around the Messages API.

**Priya:** Then I'll write it up this way: no feature toggle, no model constraint, an agent build for the four platforms you named, base64 for the Bedrock one, and a Messages API design for the other three.